Creating an agent and reviewing one are separate jobs on Claude Managed Agents (beta). For creation, an interview guides the setup of the new agent; it begins with `/claude-api managed-agents-onboard`. For review, a read-only check holds the agent's settings up against the guide titled "Secure your Managed Agents deployment"; it runs with `/claude-api managed-agents-secure`, which comes in the `claude-api` skill that Claude Code bundles.